**A notice that stays in view**

A help desk manager wants staff to see a standing reminder inside Claude Desktop about where to get support. He first tries to find a way to reword the message people see when they sign in.

In Claude for Government, that sign-in message is the system-use notification. It is fixed text and cannot be edited. The feature that fits is the **Claude Desktop banner** setting, under Appearance on the **Config** page of the admin portal. It shows a persistent banner at the top of Claude Desktop, applies to Claude Desktop only, and is Off by default. The banner is separate from the sign-in notification, so turning it on leaves that notification unchanged. It can be set at the tenant or organization level.